Jetpost, a shared-inbox plugin in the Claude marketplace, keeps memory and context in sync across the AI tools a person uses, according to its listing. Nine tools are named there: Claude, ChatGPT, Grok, OpenClaw, Hermes, Muse, Devin, Gemini and Cursor. The list is left open, since the listing follows those names with "the other AI tools you use."